Log hygiene, header preservation, and tenant coverage make up the shared request to a network team whose forward proxy intercepts TLS for MCP tunnels in Claude Enterprise. Logs must not contain the `Authorization` header. Requests from the `setup` component to `api.anthropic.com` must keep their `anthropic-beta` header as sent. Organizations using Tenant Restrictions continue intercepting `api.anthropic.com` and list the tunnel's owning organization there. All three hold under either inspection choice, exempting the tunnel client or inspecting all connections.